**When the id_token carries the address under `upn`**

ADFS is an example of an identity provider that puts the user's address in a `upn` claim, while the Claude apps gateway reads a claim called `email` unless configured otherwise. The fix is to name the right claim. That can be a single flat key, a JSON Pointer, or several keys in order, where the gateway takes whichever it finds first in the id_token. The setting for this is `oidc.email_claim` in `gateway.yaml`.

```yaml
oidc:
  email_claim: upn
```